# Design note: monitoring customer-managed encryption keys

**Context.** Our Claude API workspaces use customer-managed encryption keys (CMEK) held in our key management service (KMS). We subscribe to `external_key.failed` and `external_key.recovered` through organization webhooks, a beta feature.

**Decision.** The webhooks are one of three signals. The other two are alerts on `cmek_key` errors from the Messages API and a catch-up on missed events that runs at a regular interval.

**Latency.** With about one Messages API request a minute in each workspace that uses a key, the failure event usually comes within 30 minutes of the key being disabled or access being removed, possibly while requests still succeed. The recovery event usually comes about 30 minutes after the key works again. Lower traffic stretches both figures.

**Gaps.** An unused key might never yield `external_key.failed`, since only a request reveals a refusal. Anthropic stops waiting for a success about a day after the last refusal, so a key with no requests in that period might never yield `external_key.recovered`. A KMS outage or timeout isn't a refusal and might produce neither event. If keys at several organizations start failing at about the same time, the events and the emails might all be absent, because Anthropic or a cloud provider might be the cause.

**Error routing.** `cmek_key_disabled` and `cmek_key_network_blocked` mean that our KMS refuses Anthropic. `cmek_key_unreachable` means that Anthropic can't reach the KMS. Alert text states which of the two conditions applies.

**Handler constraint.** Missed events break the alternation, so the handler accepts back-to-back `external_key.failed` events and an `external_key.recovered` that no failure preceded.